**Q: My Claude Messages API response stopped with `pause_turn`, and there's an advisor call in it with no result. Did the advisor fail?**

No, it hasn't run yet. With the beta advisor tool (`advisor_20260301`), the executor model requests guidance from a stronger advisor model by emitting a `server_tool_use` block, and Anthropic runs the advisor server-side. Sometimes that call is left dangling at the end of a response. You then see `stop_reason: "pause_turn"` and a `server_tool_use` block without a matching result. Resume the paused turn and the advisor executes then.

This holds only when the same turn has no client `tool_use` block waiting for your result. If the executor also called one of your own tools, the stop reason is `"tool_use"`.